**Q: My main Claude Code session uses a model with a large context window. Subagents inherit that size, right?**

They don't. A subagent that isn't a fork gets a context window sized by its own model, whatever model the parent conversation runs on. The context window is the space that holds the subagent's system prompt, task message, and everything else it loads.

If you delegate to a model with a smaller window, that subagent has the smaller window. This matters when you set a custom subagent's `model` field to something other than the parent's model, particularly for high-volume jobs such as processing log files or running a test suite.